A wedding-planning platform routes all Claude API traffic for one venue group through its own workspace. Code review is currently the only guard against a request going out unlabeled, or labeled as another venue's, and the team wants such mistakes to fail outright.

The platform already has a user profile for the venue group: the record that identifies one end customer's traffic, with an ID starting `uprof_`. Attaching it to the workspace adds enforcement. The team sets `user_profile_id` in Update Workspace, or in Create Workspace for a new one.

From then on, every inference request through that workspace must carry that ID in the `anthropic-user-profile-id` header, which the Python SDK adds from `user_profile_id`. A request with another ID, or with none, is rejected.

One cost comes with the attachment: deleting the user profile later requires archiving the workspace first, which can't be undone.